**`anthropic.sessions.threads.*` span names**

The session thread endpoints of the Sessions API map to five OpenTelemetry span names, used by the Anthropic SDK and the Claude API alike.

| Span | Endpoint |
| --- | --- |
| `anthropic.sessions.threads.list` | `GET /v1/sessions/{session_id}/threads` |
| `anthropic.sessions.threads.retrieve` | `GET /v1/sessions/{session_id}/threads/{thread_id}` |
| `anthropic.sessions.threads.archive` | `POST /v1/sessions/{session_id}/threads/{thread_id}/archive` |
| `anthropic.sessions.threads.events.list` | `GET /v1/sessions/{session_id}/threads/{thread_id}/events` |
| `anthropic.sessions.threads.events.stream` | `GET /v1/sessions/{session_id}/threads/{thread_id}/stream` |